How late a supplier is gets calculated in code, using the current date and the due date, and the number is placed in the figures block of the Claude for Manufacturing plugin's supplier-quote-request skill. Lateness alone is not refusal, so a silent supplier is never switched to `declined`. Where M365 is connected, a read-only search of the inbox for the event reference is allowed. An empty result supports no conclusion about the supplier and is reported simply as "no reply found by search".